**From value to field name in a transparency log key entry**

Five values describe each key that the Compliance API's `GET /v1/compliance/transparency_log/keys` endpoint lists in `log_keys` for the beta Access Transparency transparency log. The key type, for example `ml_dsa_65` or `ecdsa_p256_sha256`, is in `algorithm`, and unsupported types are skipped. The base64 DER `SubjectPublicKeyInfo` is in `public_key`. Its SHA-256, written as 64 lowercase hex digits, is in `fingerprint`. The short value of 8 lowercase hex digits is `key_hash`. The C2SP note-verifier string `<origin>+<key_hash>+<base64 key>` is `verifier_key`.